Every month Farid, who edits a neighborhood newsletter, starts over with Claude: he points to the same folder of submissions, pastes in the same style notes, and explains again what was covered in the last issue. He keeps a text file of this setup just to copy from. Projects in Claude Cowork suit this kind of repeated job. Cowork is the feature where Claude works through the steps toward an outcome he describes, and a project holds folders, instructions and memory in one place for recurring work. After selecting **Cowork** in Claude Desktop, Farid finds the **Project or folder** picker below the message box. On claude.ai, that picker reads **Project** and lists his projects.